Aleph is a Claude Marketplace plugin for live finance data, and its listed tools for Claude include the following deletion tools:

```
delete_automation
delete_block
delete_custom_skill
delete_folder
delete_spreadsheet
delete_mcp_connector
delete_allowed_mcp_connector
```

Five are named for automations, blocks, custom skills, folders and spreadsheets. The remaining two concern MCP (Model Context Protocol) connectors, with one name for a connector and a distinct name for an allowed connector.